**Q: Is it one MCP server per API call with Claude? I was about to write a router that picks a server for each message.**

One call can connect to several servers, so no single-server limit forces you to build that router. The MCP connector, in beta on the Messages API, can connect to multiple remote Model Context Protocol servers in a single request. Add an entry for each server to the `mcp_servers` array with its own unique `name`, then give each name exactly one `mcp_toolset` in `tools`. For servers named `jira-mcp` and `notion-mcp`, the `tools` array is:

```json
[
  {"type": "mcp_toolset", "mcp_server_name": "jira-mcp"},
  {"type": "mcp_toolset", "mcp_server_name": "notion-mcp"}
]
```